Out of four hundred laptop sessions in a mapping company's quarterly export, one fails partway even when read from the first message forward. The script treats the failure as fatal, discards its progress and never reaches the remaining sessions.

The error is the Compliance API's 400 with `error.details.error_code` set to `transcript_page_read_limit_exceeded`, returned by `GET /v1/compliance/apps/sessions/local/{session_id}/messages` for a page of a very large local session (one that runs on a user's machine). Reading oldest first is the remedy for `order=desc` requests. When an oldest-first request itself returns the code, the script should not retry it and should do the following:

1. Keep the pages already read.
2. Record the session as incomplete.
3. Continue with the rest of the export.
4. Save the `request-id` response header.

The developer then contacts the company's Anthropic representative and provides that `request-id` value.